A workspace administrator at a design studio gets a request to add a bot that summarizes channels. Before approving it, Olu wants to know exactly which conversations the bot will be able to see.

For the Daily brief quickstart in anthropics/claude-quickstarts, the answer is the channels someone invites it to. The Slack app is created from a link in the README that encodes `slack/manifest.yaml`, which requests two bot scopes, `channels:history` and `chat:write`. After Install to Workspace, the person setting it up copies the Bot User OAuth Token (`xoxb-...`) from OAuth & Permissions. Then, in each channel it should read and in the channel it should post to, they run:

```
/invite @Daily brief
```

The README states that those invitations are the bot's only access. Olu can therefore decide the bot's reach one channel at a time.